The Claude Security plugin's attack surface analysis in Claude Code looks for three things:

* Code that the default configuration reaches but that no default feature uses
* Sensitive code that is reachable before login or without any user action
* Combinations of options that silently turn off a security feature

It isn't a substitute for a scan, which is the plugin job that looks for vulnerabilities.